Two teams move to Claude Fable 5.2. One lets the Claude Agent SDK handle conversation history and has nothing to adapt; the same would hold with Claude Managed Agents, Claude Code or claude.ai. The other assembles `messages` in its own backend, so it adds new turns without touching old ones, holds `system` and `tools` fixed all session, and runs a test against `claude-fable-5-2` ahead of the production cutover. The reason is the prefix check, which rejects returned thinking blocks whose preceding content has changed.